`outcome_evaluations` is not part of a Claude Managed Agents webhook body, and credential secrets are not either. The omission is deliberate: the payload is thin, holding only the event type and resource IDs. It tells the handler that something changed and which resource to look at. A handler that needs more than that notification fetches the resource, for example with `client.beta.sessions.retrieve(data.session_id)` in the Python SDK, where `data` is the event's `data` object.